**Which parts of my Claude Managed Agents setup can someone read if they get hold of the Terraform state?**

With the beta `anthropics/anthropic` provider, state holds three kinds of content in plain text:

- System prompts
- Memory content
- Inline skill files

Anyone who can read the state can therefore read your agents' instructions, the memories you defined and the skill files you wrote inline. Store it in a backend that is both encrypted and access-controlled.

Secrets are handled separately: they go in write-only arguments, whose names end in `_wo`, supplied from variables declared with `ephemeral = true`. Keep API keys and tokens out of the provider block as well, because a saved plan would hold them.